Choosing deliberately among speed, polish and user needs is one skill a person building with AI can practice. Another is reviewing a design that AI generated and giving comments precise enough to act on. A third is drawing on hierarchy, user flows, accessibility and feedback patterns while telling AI what to build. These three abilities are the stated outcomes of "Discernment for user experience", Lesson 7 of Claude Academy's "AI Fluency for Builders" course.